A patent and trademark paralegal tracks deadlines across hundreds of filings and hopes Claude can see the whole portfolio at once. In Claude for Legal, those links are on the wanted list in CONNECTORS.md (anthropics/claude-for-legal repository): connectors, meaning MCP servers linking Claude to outside systems, that the maintainers invite providers to submit.

For the `ip-legal` plugin, the list asks for:

- IP management systems (Anaqua, Clarivate IPfolio, AppColl, Patrix, Alt Legal, FoundationIP), for full docket sync in portfolio tracking
- USPTO TSDR / Trademark Status, for trademark status and deadlines in brand management
- Jira / Linear / Asana, so OSS (open-source software) clearance can monitor and respond to incoming tickets

It also wants USPTO access by customer number, giving full portfolio status and deadlines rather than just per-application lookup. These are requests, so the paralegal shouldn't expect them among the defaults.